**`server/discover` in MCP**

`server/discover` is the request through which a Model Context Protocol (MCP) server advertises its supported protocol versions and capabilities, in MCP version `2026-07-28`. Capabilities are the features a server supports, such as tools, resources or prompts. The request is mandatory, so every server must implement it. Clients may send it before any other request.

```json
{
  "jsonrpc": "2.0",
  "id": 1,
  "method": "server/discover",
  "params": {
    "_meta": {
      "io.modelcontextprotocol/protocolVersion": "2026-07-28",
      "io.modelcontextprotocol/clientInfo": {
        "name": "example-client",
        "version": "1.0.0"
      },
      "io.modelcontextprotocol/clientCapabilities": {
        "elicitation": {}
      }
    }
  }
}
```